A junior lawyer wants help from AI with her workload, but she fears that handing off too much will weaken abilities she spent years building. A tour of product buttons would not address that worry.

Claude Academy, Anthropic's resource for learning to use AI, follows the principle that AI education should increase human agency. As Anthropic explained on August 20, 2026, the learning is centered on the problems people face at work and in life instead of simply showing how to use products and features. The materials also encourage learners to keep practicing the skills that matter to them in order to prevent skill atrophy, the fading of an ability through disuse. Anthropic's example fits her work: the collection of legal use cases teaches how to use Claude while offering a chance to reflect on which tasks should stay with the learner.